**Q: Technically, what is the Quinbook plugin? I assumed it was just a set of prompts.**

That assumption is off. According to its Claude marketplace listing, the Quinbook plugin is an MCP server that exposes the quinbook API. MCP, the Model Context Protocol, is the way a server offers tools to Claude, and this server's tools are how Claude reaches the API of the quinbook ticketing system. Skills do come bundled with the plugin, but the core of it is the server, with read tools for looking things up and write tools for making changes in quinbook.